Three variables, `AZURE_FEDERATED_TOKEN_FILE`, `AZURE_CLIENT_ID` and `AZURE_TENANT_ID`, reach an AKS pod by injection when it is set up to call the Claude API through Entra Workload Identity. The `azure-workload-identity` webhook adds them under two conditions. The pod runs as a ServiceAccount whose annotation `azure.workload.identity/client-id: <IDENTITY_CLIENT_ID>` supplies the value of `AZURE_CLIENT_ID`, and it carries the workload identity label. In the pod manifest, with `claude-inference` as the annotated account, the relevant lines are these:

```yaml
metadata:
  labels:
    azure.workload.identity/use: "true"
spec:
  serviceAccountName: claude-inference
```